**Q: I've been running Claude Managed Agents from Python for a while and want delta streaming for both events and threads. I assumed they shipped together. Did they?**

They shipped about three weeks apart. Version 0.115.0 of the Anthropic Python SDK, released on 2026-06-30, added Managed Agents event delta streaming. That release also brought agent overrides, reverse pagination, vault credential injection scoping, and webhook events for agents and for deployments. Threads delta streaming came in version 0.118.0 on 2026-07-22, together with Managed Agents model effort and initial session events. For both kinds of delta streaming, 0.118.0 is the first release that includes the pair.